Every Friday night, an engineer at a New York retailer logs in and tells an agent to run the weekly scan. She already has the agent and its environment set up in Python and wants one call that removes the chore.

The call is `client.beta.deployments.create` in the Python SDK, which creates a scheduled deployment in Claude Managed Agents (beta). The deployment lets the agent start its own sessions on a cron schedule. Below, `agent` and `environment` are her existing objects:

```python
deployment = client.beta.deployments.create(
    name="Weekly compliance scan",
    agent=agent.id,
    environment_id=environment.id,
    initial_events=[
        {
            "type": "user.message",
            "content": [{"type": "text", "text": "Run the weekly compliance scan."}],
        },
    ],
    schedule={
        "type": "cron",
        "expression": "0 20 * * 5",
        "timezone": "America/New_York",
    },
)
```

The `initial_events` list holds the message that begins each session's work. The expression `0 20 * * 5` with `America/New_York` schedules it for Fridays at 8:00 PM local time.